**Q: I'm fairly new to caching in the Claude Messages API. Is there a type that describes why the cache was missed, and is it just a single object with one shape?**

The type is `CacheMissReason`, and it is not one fixed shape. It is a union, so a given value is one of several distinct types, six in all. Three of the six are `CacheMissModelChanged`, `CacheMissSystemChanged` and `CacheMissToolsChanged`, and the union has three more members beyond those. Code that branches on a `CacheMissReason` and covers only the model, system and tools cases therefore handles half of the possible types.